**Code review: pairing batch results with their prompts**

A pull request adds this Python helper for the Claude Message Batches API, which processes many Messages requests asynchronously. Here `client` is an `anthropic.Anthropic()` instance, and `prompts` is the list of inputs in submission order.

```python
def pair(client, batch_id, prompts):
    results = list(client.messages.batches.results(batch_id))
    return list(zip(prompts, results))
```

**Comment 1: positional matching is unsafe.** Nothing guarantees that results come back in the sequence in which requests were created. A batch might return `my-second-request` ahead of `my-first-request`, and `zip` would then attach answers to the wrong prompts. Always match on `custom_id`, the unique identifier set on each request.

**Comment 2: `list()` gathers everything in memory.** The `results` method streams in memory-efficient chunks so that results can be handled one at a time. Loop over it directly.

**Comment 3: result types are ignored.** Branch on `result.result.type`, since only a `succeeded` result includes a message.

The underlying data is `.jsonl`: one JSON object per line, each describing a single request and carrying its identifier.

```jsonl
{"custom_id":"my-first-request","result":{"type":"succeeded","message":{...}}}
```

The message body is abbreviated above. Results use the API version of the request that created the batch, which matters for code that parses them.

**Suggested rewrite**, with prompts stored in a dictionary keyed by `custom_id`:

```python
def report(client, batch_id, prompts_by_id):
    for result in client.messages.batches.results(batch_id):
        prompt = prompts_by_id[result.custom_id]
        match result.result.type:
            case "succeeded":
                print(f"Success: {prompt}")
            case "errored":
                print(f"Error: {prompt}")
            case "expired":
                print(f"Expired: {prompt}")
```